Two services that call the Claude API with different keys can have their token usage reported apart from the rest of a Claude Console organization's traffic. First, retrieve the IDs of those keys from the List API Keys endpoint. Then send them to `/v1/organizations/usage_report/messages`, the usage endpoint of the legacy Usage and Cost API, writing one query parameter per key:

```text
api_key_ids[]=apikey_01Rj2N8SVvo6BePZj99NhmiT&api_key_ids[]=apikey_01ABC123DEF456GHI789JKL
```

The repeated filter is `api_key_ids[]`.